**try/except with ToolError in the MCP Python SDK**

Wrapping an API call in `try`/`except` and raising `ToolError` inside the `except` block is how a tool built with version 2 of the MCP Python SDK explains an API failure to Claude. The `except` clause intercepts the library's exception, and `ToolError` stops the function, marks the result as failed, and sends the written message. In this room-booking example, `api` is the tool's connection to the booking API:

```python
from mcp.server.mcpserver.exceptions import ToolError

# Inside find_available_rooms:
try:
    rooms = await api.get("/rooms")  # call the booking API
except httpx2.RequestError:  # no response arrived
    raise ToolError(
        "The booking API isn't responding. "
        "Tell the staff member to try again later."
    )
```